A travel planner calls flight and hotel tools in a loop with Claude Haiku 5.5. To save time, the developer wants to stop Claude's reasoning after the first search result comes back. A trial also showed that long conversations stopped hitting the cache after the switch.

On the Messages API, `thinking.type` controls this, and `"disabled"` turns thinking off on Claude Haiku 5.5 at `high` effort or lower. The value should change only between turns, never during a tool loop. Let the planner finish its tool calls and deliver its answer, then switch for the next turn.

Two costs come with a switch. Changing `thinking.type` causes cached messages to miss, which explains the trial result. Thinking blocks kept from earlier turns also continue to be billed as input after thinking is off.